Nadia is on call when a nightly test suite starts failing. Her Claude Code review helper comments on code quality, but she wants something that tracks down the cause and then repairs it.

The example `debugger` subagent is built to both analyze and fix issues. A subagent is a specialized assistant that works in its own context window, and this one has the following frontmatter:

```yaml
---
name: debugger
description: Debugging specialist for errors, test failures, and unexpected behavior. Use proactively when encountering any issues.
tools: Read, Edit, Bash, Grep, Glob
---
```

The difference from the example code reviewer is Edit, which the debugger includes because fixing bugs requires modifying code. Its instructions have it capture the error message and stack trace, identify reproduction steps, isolate the failure location, implement a minimal fix, and verify the solution. For each issue it reports the root cause and supporting evidence.